`cma-dispatcher` is scaled to zero replicas before old sandboxes are cleared during the egress gateway install for self-hosted Claude Managed Agents on Kubernetes. Those older sandboxes can't start their workers after the change.

```bash
kubectl -n cma scale deployment cma-dispatcher --replicas=0
kubectl -n cma delete sandboxwarmpools --all
kubectl -n cma delete sandboxclaims --all
```

On Google Kubernetes Engine (GKE), add `kubectl -n cma delete sandboxes --all`. Rerun `kubectl -n cma get sandboxes,pods,pvc` until nothing is found. Copy out what you need beforehand, because every session's `/workspace` files, finished sessions included, are deleted permanently. An environment that has run no sessions skips this step.